**Our evaluation jobs and our production assistant both call the Claude API. Can I tag only the production calls so Enterprise Frontier Safeguards covers them?**

Tagging individual calls won't work, because the unit of control is the workspace. On Claude Platform, Enterprise Frontier Safeguards (EFS, in beta) is turned on for a workspace in the Claude Console, and from then on it covers every request to every model in that workspace. You can't select models or requests within it.

To get the split you want, run the production assistant in a workspace with EFS on and move the evaluation jobs to a different workspace without it. The production assistant can't stay in the Default Workspace, since the Default Workspace can't use EFS.